**`"access": "read_only"`: when to set it**

`"access": "read_only"` attaches a memory store to a Claude Managed Agents session so that the agent can read it but not change it. A memory store (beta) holds text documents that persist across sessions, and it attaches as `read_write` unless told otherwise. Prefer `read_only` for reference material, shared lookups, and every other store the agent has no need to modify. Enforcement happens at the filesystem level, so the mount itself rejects writes.

```python
{
    "type": "memory_store",
    "memory_store_id": store.id,
    "access": "read_only",
}
```

That dictionary belongs in the `resources` array of the Python `client.beta.sessions.create` call.